If the correct tunnel's page in claude.ai doesn't show your install's connect token, ask an Owner or Primary Owner for one there. That request begins **Store a connect token**, part of fixing a wrong MCP tunnel domain or ID in Claude Enterprise. Two cases differ: a token already on the page means nothing is stored, and an added host postpones the step until directed later. For a research preview tunnel, release 3.0.0 or later is a prerequisite.